A spreadsheet at a trivia-night company lists the token size of every question pack, all measured while its quiz host ran on `claude-opus-4-6`. The team now plans a move to `claude-opus-4-8` and intends to carry the spreadsheet over unchanged, since the text is identical.

Those numbers need to be measured again. A count depends on the model's tokenizer, the component that turns text into tokens. Claude 4.7 and later models and Claude Mythos Preview use a newer tokenizer, and the same input text produces approximately 30 percent more tokens on them than on earlier models. A flat 30 percent markup won't be exact either, because the increase depends on the content and workload shape.

Recounting with token counting against the planned model gives the right figures. In the Anthropic Python SDK:

```python
response = client.messages.count_tokens(
    model="claude-opus-4-8",
    messages=[{"role": "user", "content": question_pack}],
)
print(response.json())
```

Here `client` is `anthropic.Anthropic()` and `question_pack` is the pack's text.